`still_queued` and `cancelled`, the two UUID lists in the TypeScript Agent SDK's interrupt receipt (`SDKControlInterruptResponse`, Claude Code v2.1.205 or later), share three caveats:

* Only messages enqueued with a UUID appear, so an empty array doesn't mean nothing else will run.
* Only main-thread messages are listed, and messages addressed to a subagent are out of scope.
* UUIDs that the client never sent can appear, such as triggers of session-scoped scheduled tasks. Ignore unrecognized UUIDs instead of treating them as an error.